**Q: New to this! I'm renaming a Workspace through the Claude API and want to give it a purple label. Can I send "purple" or a short code like #63B? And how long can the name be?**

Neither of those color values fits. In an Update Workspace request (`POST /v1/organizations/workspaces/{workspace_id}`), `display_color` is the hex color code that represents the Workspace in the Anthropic Console. It has to match `^#[0-9A-Fa-f]{6}$`: a `#` followed by exactly six hexadecimal digits, with a maximum length of 7 characters. A value such as `#6C5BB9` passes.

For the rename, use `name`, which must have at least 1 and at most 255 characters, so an empty string is out.

```json
{"name": "Workspace Name", "display_color": "#6C5BB9"}
```